Each item in the teacher guide of Anthropic's `k12-check-for-understanding` skill (repository `anthropics/k12-teacher-skills`) shows a "✓ Correct answer:" line followed by an interpretation table. The table has three columns, Response, What it suggests and Suggested next step, with one row per answer choice. The row for the correct answer says what the student can now do, per the confirmed focus, and what extends or advances it:

```html
<tr class="correct-row">
  <td>[Correct answer]</td>
  <td>Student [what they can now do, per the confirmed focus]</td>
  <td>[What extends or advances this]</td>
</tr>
```